**Going from terminal to Desktop and back with one Claude Code session**

A conversation can start in the Claude Code CLI, be closed there, continue in the Claude Desktop app, and later be located again with `claude --resume` in the terminal. That works because no duplicate is created along the way: the app carries on the original session, with the whole conversation and its context intact. The Desktop command that behaves this way is `/resume`, entered in the Code tab's prompt box and available only in local sessions.